Whether a copy is given away or sold makes no difference to three duties of the person distributing it: handing on the same freedoms they received, ensuring the recipients receive or can obtain the source code, and showing those recipients the terms so that their rights are known to them. These duties are set out in the preamble of the GNU General Public License version 3, the license under which the anthropics/skills third-party notices list FFmpeg 7.0.2.